A backend developer at a travel company asked Claude to plan several ways of writing a destination guide. The reply arrived as one long block of text, and his code has no clean way to tell the reasoning apart from the list of jobs to hand out.

The Claude Cookbook's orchestrator-workers recipe, written in Python, solves this with XML. The orchestrator, the LLM that plans the subtasks, is asked to reply in tagged sections, and `FlexibleOrchestrator.process()` reads them in three lines:

```python
analysis = extract_xml(orchestrator_response, "analysis")
tasks_xml = extract_xml(orchestrator_response, "tasks")
tasks = parse_tasks(tasks_xml)
```

`extract_xml(text, tag)` is a regex helper from `util.py` that returns what sits inside a given tag. The reasoning ends up in `analysis`. The raw task markup goes to `parse_tasks()`, which produces a list of dictionaries with `type` and `description` keys, ready for his code to loop over when calling the worker LLMs.